`append` is one of the two required methods of a Claude Agent SDK `SessionStore`, the adapter that mirrors session transcripts to your own backend. The SDK calls it while a query runs and hands it transcript entries in batches. Every entry is a JSON-safe object and corresponds to one line in the local JSONL transcript file. Its TypeScript signature takes the key of the transcript and the batch:

```typescript
append(key: SessionKey, entries: SessionStoreEntry[]): Promise<void>;
```